A firewall engineer at a manufacturing firm reviews a change request for Claude Desktop. The app will run on third-party inference, meaning that it uses the firm's own inference provider, so he proposes striking every Anthropic-looking hostname from the request to keep the rule set short.

One of those entries has to stay. Whatever the third-party configuration contains, Claude Desktop requires `downloads.claude.ai`, and the perimeter firewall has to allow it. The only exception is a device installed with the offline installer variant of the app. For his fleet, that gives a simple split: laptops installed the regular way need `downloads.claude.ai` open, while machines set up from the offline installer variant don't. The remaining hosts depend on the configuration, and the administrator exports them from the **Egress** section of the app's configuration window.